The interactive-commands reference is a file in the command-development skill of the plugin-dev plugin, kept in Anthropic's GitHub repository anthropics/claude-plugins-official at `plugins/plugin-dev/skills/command-development/references/interactive-commands.md`. Titled "Interactive Command Patterns", it is a guide to creating Claude Code slash commands that gather user feedback and make decisions through the AskUserQuestion tool, which presents the user with questions and labelled options while a command runs.